**Q: I'm splitting our beta MCP tunnel replacement into tickets. How many stages are there, and in what sequence?**

For a Claude Enterprise tunnel whose page in claude.ai says "This is a beta tunnel," plan seven tickets in this order:

1. Set up a new tunnel.
2. Add the new connectors.
3. Move members to the new connectors.
4. Remove the old connectors.
5. Stop the old install.
6. Archive the old tunnel.
7. Delete the old credentials.

Note on the second ticket that the old connectors stay in place until step 4, and on the fourth that removal waits until members have connected. Mark the sixth as irreversible, because archiving is permanent.